`/eval-builder` is a Claude Code command, currently in public beta, that measures the `/code-review` command against a repository's own history. It builds an eval that runs `/code-review` on old pull requests taken from Git and checks whether the review would have caught the bugs in them. The results show which past bugs `/code-review` misses, and `/eval-builder` then helps you write rules in `REVIEW.md` so that the review catches more of them.

```text
/eval-builder
```